**Q: Is Claude Code in the desktop app limited to running on my own machine, or can a session run somewhere else?**

It can run elsewhere. In the Claude desktop app's **Code** tab, the environment selector, which is the first control in the row under the prompt box, offers these choices:

- **Local** works on a project folder on your computer.
- **Cloud** runs sessions in the cloud, and they continue even if you close the app.
- **SSH** connects to a remote machine such as your own server, a cloud VM, or a dev container. You add a connection first.
- **WSL**, on Windows, runs the session inside a WSL 2 distribution.

In the app's earlier layout, a new session shows the environment above the prompt box.